SEP-994, titled "Shared Communication Practices/Guidelines," is a Process-type SEP of the Model Context Protocol (MCP). It was created on 2025-07-17 by the author @localden, lists no sponsor, and is tied to pull request #1002 in the `modelcontextprotocol/modelcontextprotocol` GitHub repository. The document lays out the communication strategy and framework for the MCP community. It does three things: it names the official channels where contributors communicate, it gives guidelines for using those channels, and it defines processes for documenting decisions.